**I'm drafting the email to request EFS for our Google Cloud projects. Who gets it, and is there anything I should mention up front?**

Send it to your Anthropic account team. They provide both the access to Enterprise Frontier Safeguards (EFS, in beta) on Google Cloud's Agent Platform and the setup guide. If your company has no account team, contact the Anthropic sales team at https://claude.com/contact-sales.

Before writing, check whether data retention or data sharing is turned on for any Claude model in your projects. If either one is on, even for a single model, tell them that first.